# Questions about `spawn-runner` hook metrics in Claude Code self-hosted environments

The orchestrator in a Claude Code self-hosted environment (public beta, Team and Enterprise plans) invokes the `spawn-runner` hook to start runners for queued sessions. The Prometheus series named here all start with `claude_code_self_hosted_orchestrator_`.

**How do I see whether the hook is succeeding?**
`spawn_hooks_total{result}` is a cumulative count of outcomes: `ok`, `retryable`, or `non_retryable`.

**Why doesn't that count match the runner's `sessions_started_total`?**
The first counts hook invocations and the second counts session children that runners spawn. They diverge when a runner's capacity is above one, when you keep warm pools, and when a runner is spawned again for the same session. Don't compare them.

**Where is the reason for a failure?**
On Claude Code v2.1.341 or later, `spawn_hook_failures_total{cause}` sorts failures into `exit_code`, `timeout`, `signal`, `exec_error`, `session_refused`, and `setup_error`.

**How long do hooks run?**
`spawn_hook_duration_seconds` is the histogram of hook durations.

**Can busy hooks delay polling?**
Yes. The `--hook-concurrency` flag fixes the number of hook slots, and an orchestrator with no free slot waits for one before polling for sessions. Claude Code v2.1.348 or later exposes `spawn_hook_slots` for the total and `spawn_hook_slots_busy` for those in use.

**Which series suits a p50 or p99 alert on queue time?**
Use the `session_queue_wait_seconds` histogram. It records how many seconds each session spent in the queue before the orchestrator claimed it for spawn, based on the queue-wait timestamp that the control plane sends with the spawn request. Pre-warming spawns contribute no samples. To separate waits by spawn reason, such as `resumed`, use `session_queue_wait_by_reason_seconds{reason}` on v2.1.328 or later.